**Q: I assumed that anything Anthropic says about respecting privacy is aimed only at certain customers. Whom does its statement actually cover?**

The statement isn't worded for one group of customers. In the Claude Help Center, Anthropic says that it "respects the privacy of everyone that engages with our products." The scope it names is everyone who engages with Anthropic's products, and the sentence doesn't single out a plan, a product or a type of user. Bear in mind that this is a brief, general statement of Anthropic's position and not a description of specific practices. Anthropic pairs it with a pointer to its Privacy Center, which is the place to visit for more information about its privacy practices.